# Worked example: one lost refresh, second by second

A Java service uses Anthropic's full refresh sample for Linked billing (Claude Platform OAuth, beta) to renew a customer's OAuth tokens. The sample's limits are 2 seconds to reach `auth.claude.com`, 10 seconds for an answer, and 4 seconds from the first request for any second one.

At 0 seconds `refreshConnection()` sends the refresh token. At 1 second the network drops with the request already out. The 4-second deadline hasn't passed, so a second request goes, with time to arrive inside the 30-second window that opens when a token is replaced. Had the first request instead waited the full 10 seconds, the deadline would have ruled out a resend.

Suppose the second request is lost too. The token must not go out a third time. If the first send replaced it and the second arrived, a further repeat inside the window would get `invalid_grant`, with the connection staying. The same refusal meets even a first repeat when the token was under 30 seconds old at replacement.

`refreshConnection()` fails with `RefreshOnHoldException`, the name used in Java, C# and PHP (Python uses `RefreshOnHoldError`). Every later call for this customer fails the same way, and the stored `onHold` and `holdReason` fields record why.

Because a network loss stopped this customer, the server may be faulty. The team pauses the other customers and refreshes just one. New tokens would let the rest resume, `invalid_grant` would mean testing another customer, and anything else keeps the pause.

A different ending is milder. If new tokens arrive and only the secret-store write fails, the sample repeats the write and not the refresh, and the exception's `newTokens` holds the tokens to store.